**I want Claude Code to teach me as it goes. Do I need to write my own output style file?**

Probably not. An output style is a set of instructions injected into Claude Code's system prompt, and Anthropic advises checking the built-in ones before writing a custom file. The built-in Proactive, Explanatory and Learning styles cover the most common needs: autonomy, teaching mode and collaborative coding. Since teaching mode is among those needs, a built-in style may serve you without a style file of your own to maintain.